**A slow first answer is not a hang**

During a hackathon, Fatima types her first question into a freshly launched terminal chatbot, sees nothing for fifteen seconds, kills it and starts over. After three rounds of this she suspects a bug. She is running the TypeScript client from the Model Context Protocol (MCP) tutorial "Build an MCP client", and the delay is expected.

The first response might take up to 30 seconds to return. The time passes while the MCP server initializes, Claude processes the query, and tools are being executed. This is normal, and the process should not be interrupted during that initial waiting period.

Fatima's remedy is to submit the query and leave it alone for the full 30 seconds. Subsequent responses are typically faster, so the opening wait is not a measure of how the rest of her demo will feel.